Tomás keeps a deliberately minimal Cursor setup and adds editor plugins only when he chooses to. He runs Claude Code in a standalone terminal window, types `/ide`, and notices afterward that Cursor has gained a new extension.

That install is governed by the Claude Code global config key `autoInstallIdeExtension`. It is a Boolean that defaults to `true`, and in that state `/ide` installs the Claude Code IDE extension into a running VS Code, Cursor, or Devin Desktop when the command is run from an external terminal. With `false`, `/ide` leaves the extension uninstalled.

To prevent it, Tomás saves this in `~/.claude.json`:

```json
{
  "autoInstallIdeExtension": false
}
```

The key has to live in that file, because Claude Code ignores it in `settings.json`.